A data engineer runs a nightly job that must reach two of her company's Anthropic workspaces, staging and production. She assumes that because her access rule covers both, a single token will work in both.

That isn't how federation rules behave in the Claude API. A federation rule binds an external OIDC identity to Anthropic and mints an OAuth access token at exchange time, and each such token is scoped to exactly one workspace where the rule is enabled. When the rule is enabled for more than one workspace, the caller picks which workspace at the moment of the exchange. Her job therefore chooses staging or production when it exchanges its identity, and the resulting token covers only that choice. For rules enabled via `workspace_ids` or `applies_to_all_workspaces`, the target service account must also be a member of the chosen workspace.